Scheduled tasks in Claude Cowork are tasks that a user creates and saves so that Claude can run them later. A saved task can be run on demand, or it can run automatically on a cadence that the user chooses. Scheduled tasks run in the cloud, so no device has to be online. Cowork, which includes this feature, is available on paid Claude plans.